**Q: Which time periods does advertised performance have to show?**

Under the SEC compliance checklist in Anthropic's Claude for Financial Advisors plugin, performance of any portfolio or composite other than a private fund must include 1-, 5- and 10-year periods. If the portfolio hasn't existed that long, its life is shown instead. Each period gets equal prominence, and each must end no earlier than the most recent calendar year-end. Private funds are carved out of this particular check. The item belongs to the checklist's performance advertising checks under the SEC's Marketing Rule, Rule 206(4)-1, and the checklist describes itself as a snapshot of the rules as of July 2026.